**Our old profile sets `requireCoworkFullVmSandbox` to true, so Claude Desktop's tools are forced into a VM. Should I carry it over?**

No, remove it. The key is deprecated: on third-party (3P) deployments, Claude Desktop no longer reads `requireCoworkFullVmSandbox` and ignores any value set for it. Your `true` is therefore not forcing anything.

The key, labeled "Require full VM sandbox," is a boolean with a default of false that dates from version 1.2581.0. Its description is to run tools inside an isolated VM instead of the host, giving stronger isolation at the cost of slower file access and no host-process tools. It is not available in the Admin Console either.